An impatient product executive flips to the end of a memo on a lookalike app, hoping for a yes or no so he can demand that the rival stop. The memo was produced with the infringement-triage skill in Anthropic's ip-legal plugin (claude-for-legal repository), and its summary is a table:

```markdown
| Factor | Flag | Direction (senior / accused / mixed) |
|---|---|---|
| [factor 1] | [note] | [direction] |
```

Each factor gets a flag and a direction: toward the senior party, toward the accused, or mixed. The conclusion line then reads "This skill does not conclude" and notes that attorney judgment is required before acting. The template gives the reason: acting on a triage without attorney review is how companies end up on the wrong side of fee awards, Rule 11 sanctions, declaratory-judgment actions and enhanced damages.